**Some calls need the linked billing header and others don't**

An application may send two kinds of Claude API traffic: requests that include `billing_policy` and requests that omit it. Only the first kind must opt in to the linked billing beta. The second kind can go out with no linked billing header at all. For the requests that do opt in, the beta header to send is `user-profiles-billing-2026-10-01`.